**Why Claude Code still fetched every submodule**

Even on v2.1.295 or later, where a plugin marketplace clone normally includes just the git submodules with plugin files in them, Claude Code falls back to fetching them all when it has no way to work out which ones matter. One trigger is a file it fails to read, whether `.gitmodules`, a config file of the plugin, or the marketplace file. Another is a repository that counts in its entirety as a single skill's directory, which happens when `SKILL.md` sits at the root.